Helm chart 2 (or earlier) and the research preview's Docker Compose file are the installs behind the banner "This is a beta tunnel" on a Claude Enterprise MCP tunnel's page in **Organization settings > Tunnels**. A tunnel with this banner can't be upgraded in place and must be replaced. The banner selects this path, and the **Beta** badge does not. Before replacing the tunnel, complete the research-preview upgrade checks, which cover access, any Tunnels API key, the IP allowlist and any Beta token.